Ken imports specialty tea. He asked a chatbot about a supplier and got a confident answer that turned out to be made up. Another day it seemed unaware of a recent change in his market. Now he is unsure when to trust it at all.

These two experiences match limitations covered in the Claude Academy course "AI Fluency for small businesses." The course teaches learners to recognize the capabilities and limitations of generative AI, including hallucinations (fabricated answers like Ken's first case) and knowledge cutoffs (missing recent information, like his second). The purpose is to set realistic expectations for business use. The part titled "How AI works," which has 1 lesson, builds a working mental model of what today's AI can and can't do reliably and why those limits matter in a business.